**When extra content sinks an otherwise correct RAG answer**

Added detail is not always harmless when answers about documentation are graded. A response can state the key fact and still fail if it surrounds that fact with claims that may not be accurate. This happened once with a question about pre-filling Claude's response: the core point was present, but it was mixed with unverified statements. Citing the need to be strict about accuracy, the Claude 3.5 Sonnet judge returned false. The case comes from the recorded end-to-end evaluation in the Claude Cookbook's Retrieval Augmented Generation (RAG) guide of July 2, 2024.